**Decision guide: keep the quickstart's example driver or write another**

A driver is the code that executes calls from Claude's browser toolset (`browser_toolset_20260801`) in a browser. The Browser Toolset Quickstart in anthropics/claude-quickstarts includes a Python and a TypeScript one: a few hundred lines, one Chromium tab over the raw Chrome DevTools Protocol, five tools.

*Is the goal to learn the interface?* The example serves that purpose. It is not production code.

*Does the task need more actions?* Missing are screenshots, scrolling, typing, form input, find, tabs, uploads and downloads, console and network reads, and JavaScript execution. Modifier keys on clicks, more than one tab and cleanup after Ctrl-C are absent too; in TypeScript the temporary profile directory stays behind.

*Could the pages misbehave?* Once a page stops answering, including one that opens an alert, confirm or prompt dialog, each later call, even `navigate`, fails after 60 seconds. If a script replaces the page before its document is parsed, `navigate` gives up after 30 seconds. When a click or page script triggers a navigation, the next read can fail once or return the old page, and the model reads again or waits.

*Is it headed for production?* According to the README, a production driver needs most of what the example leaves out.

*Should a person approve some tool before it runs?* Pass a `confirm` hook as the toolset's `confirm` option, in the same place as the URL policy. The example driver enables no tool requiring one.

Swapping is simple because the `run` script depends only on the SDK's abstract browser toolset. Build the other driver, pass it in `tools`, loop over the tool runner, and close the driver when the loop ends.